On Claude Models on Google Cloud (Anthropic managed), as on Claude Platform, any one of three changes to a workspace permanently starts recording of Anthropic personnel access to covered data. Those changes are disabling Anthropic Human Review, attaching a customer-managed key, and enabling the Enterprise Frontier Safeguards (EFS) beta. The effect applies one workspace at a time, and the feature that comes on is Access Transparency. For a company offering EFS to customers, the organization carrying that customer traffic is an exception with separate rules.